Last month, a freelancer building a tide-forecast agent exported an API key and a test endpoint in his shell, then forgot about them. He's about to bring back the previous version from that same shell.

Those leftovers would affect a Docker Compose redeploy of self-hosted Claude Managed Agents. Compose passes `ANTHROPIC_BASE_URL`, `ANTHROPIC_API_KEY` and `ANTHROPIC_AUTH_TOKEN` to the server, which uses them for model calls.

A fourth variable matters too. A terminal value of `CMA_SANDBOX_WORKSPACE_KEEP` overrides the `0` in `.env` that turns off idle cleanup, the deletion of idle sessions' `/workspace` files.

Clear all four before the redeploy, in the terminal where Compose commands run:

```bash
unset ANTHROPIC_BASE_URL ANTHROPIC_API_KEY ANTHROPIC_AUTH_TOKEN
unset CMA_SANDBOX_WORKSPACE_KEEP
```